Seven models, none of them from the Mythos line, make up one platform's list for progress updates, the beta Messages API feature that displays Claude's short notes between tool calls. They are Claude Sonnet 5.5 and 5.6, Claude Opus 5.5 and 5.6, and Claude Fable 5, 5.1 and 5.2. The platform with this list is Claude Platform on AWS. Claude Mythos 5.2 and Claude Mythos 5.1 appear among the nine models on the Claude API but are missing from it.